A furniture shop's website has a chat widget, and its developer is designing a private line-by-line format to carry Claude's reply from the server to the page as it is written. That format is unnecessary, because the Claude TypeScript SDK can relay a stream itself.

On the server, create the stream and return it as a response:

```typescript
const stream = client.messages.stream({
  model: "claude-opus-5-6",
  max_tokens: 64000,
  messages: [{ role: "user", content: "Hello" }],
});
return new Response(stream.toReadableStream());
```

In the browser, import `MessageStream` from `@anthropic-ai/sdk/lib/MessageStream`. Given the response `res` from that route, call `MessageStream.fromReadableStream(res.body!)`. The result offers `.on("text")` for text fragments and `finalMessage()` for the complete message, and the page needs no API key. The relay forwards every event, including thinking and tool calls, so send only the text if shoppers shouldn't see those.